**Allowlists and blocklists for Claude in Chrome**

Allowlists and blocklists are organization-level controls that admins on Team and Enterprise plans can configure for Claude in Chrome. An allowlist restricts Claude to accessing approved sites only. A blocklist prevents Claude from accessing specific sites, and it applies regardless of user permissions. Both are additional controls that affect the permissions Claude has in the browser.